Anthropic's case study of Adalat AI, a legal-tech nonprofit in India, describes an information access crisis facing Indian litigants. According to the study, most court portals have non-intuitive navigation, multiple CAPTCHAs and content overwhelmingly in English. That combination makes them effectively unusable for low-income or non-English-speaking communities, and families often have no idea what is happening in their own cases.